**Citations with Claude Opus 5.6: does the rating still hold?**

Take an organization with legacy zero data retention (Legacy ZDR) that uses citations on `/v1/messages` with Claude Opus 5.6. Citations are fully eligible for ZDR, yet the rating applies to this pairing only if the organization qualifies to use Claude Opus 5.6 under Legacy ZDR. The reason is that Claude Opus 5.6 is a Covered Model, one that requires 30-day retention absent such qualification. This model condition attaches to every Legacy ZDR "Yes" in the Claude API feature eligibility tables.